**Session owner on a Claude Code self-hosted runner**

The owner is the identity a self-hosted runner locks to when it claims its first session. For a session a user starts, the owner is that user's account. Claude Tag channel sessions run with no user account attached, so their owner is the Claude Tag agent that started them, whoever sent the Slack message. A runner locked to such an agent serves sessions started by different people when it runs with `--capacity` above one or a positive `--drain-grace-sec`. Claude Code self-hosted environments are in public beta on Team and Enterprise plans.